**Size and scope of the claude-quickstarts `agents` code**

The `agents` reference implementation in anthropics/claude-quickstarts keeps its core logic under 300 lines of code. According to its README, the implementation is not prescriptive, and it lacks production features on purpose. Developers are invited to translate its patterns into their own programming language and production stack, and the README adds that Claude Code can help with that translation.